Which workspace an API key belongs to determines how the link to a Claude Managed Agents (beta) session trace is written. Keys in the Default workspace use the literal word `default` after `/workspaces/`, and keys elsewhere use their workspace ID in that position. The session ID completes the address, giving `https://platform.claude.com/workspaces/default/agents/sessions/{session.ID}` in the Default case. This C# snippet makes the workspace segment easy to swap:

```csharp
var workspace = "default"; // use your workspace ID if the key is not in the Default workspace
Console.WriteLine($"https://platform.claude.com/workspaces/{workspace}/agents/sessions/{session.ID}");
```